**Q: I gather the ip-legal send mode can also draft our rejection of a cease-and-desist we think is wrong. Is that so?**

That's right. The cease-desist skill in Anthropic's claude-for-legal repository suggests running the response letter through send mode, reframed as a response:

```
/ip-legal:cease-desist --send
```

Responding firmly is option C in the skill's receive mode. It fits when the sender's claim is weak, overbroad or factually wrong and you want to close the matter down without litigating. The skill attaches a warning to it: a firm rejection locks in a position, and if the claim is in fact colorable, your response becomes an exhibit.